**`get_sort_key`: ordering Claude API citations**

`get_sort_key` is a small Python function in the Claude Cookbook's Citations notebook that returns the position at which a citation starts. It tries three fields in turn with `hasattr`: `start_char_index`, then `start_page_number`, then `start_block_index`. If a citation has none of them, the function returns 0. Passing it as the `key` to `sorted` orders the citations attached to one text block (`content`) of a Claude API response.

```python
def get_sort_key(citation):
    if hasattr(citation, "start_char_index"):
        return citation.start_char_index
    elif hasattr(citation, "start_page_number"):
        return citation.start_page_number
    elif hasattr(citation, "start_block_index"):
        return citation.start_block_index
    return 0  # fallback

sorted_citations = sorted(content.citations, key=get_sort_key)
```